`read_only: true` on a Claude Tag Bundle credential is a statement about the Claude Tag API, the beta API for Claude Enterprise organizations only. It means that this API can read the credential but can't update or delete it. The flag doesn't describe what Claude can do, so it shouldn't be taken to mean that Claude is restricted to reading data from the service that the credential is for. Edits and deletions of a flagged credential happen in claude.ai.